**Triage for Safety Cases API failures that affect more than one message**

A failure that hits every call to the Safety Cases API usually comes from setup, while a failure on one message has narrower causes. Start with the broad symptoms below. A "message read" here means a request to read a flagged message.

*All requests come back 400.* Two things need to be true. The Compliance API has to be turned on, and every request has to carry the `anthropic-version` header. Confirm both, since either one can be the cause.

*Listing Safety Cases fails with 401, 403, or 404.* These three codes share one remedy on a list request: go back through the steps for getting access to the Safety Cases API and compare your setup with each of them.

*A request returns 429 or 503.* Send it again later. Organizations on Claude Platform on AWS or Claude Models on Google Cloud (Anthropic managed) should also make sure that their message reads stay inside the rate limit for those reads.

*Each message read returns 404.* On Claude Platform, look at the credential first. A Developer API key produces this error, and the read needs an access token for flagged messages. Unset `ANTHROPIC_API_KEY` and `ANTHROPIC_AUTH_TOKEN` when they contain other credentials.

On any platform, compare the requests with the limits on message reads and try again later. Errors that continue after that are a matter for your Anthropic account team. Ask about two possible causes: Anthropic hasn't turned on message reads for your organization, or your organization no longer has Anthropic's approval to turn off Anthropic Human Review.